**Troubleshooting: Claude tool arguments stream in bursts**

**Symptom.** Streaming is enabled on a Claude API request that uses tools, yet the tool arguments do not appear steadily. The output stalls, a block of text arrives all at once, and then it stalls again.

**Cause.** This pattern comes from the Anthropic API's default JSON validation of tool arguments. The API keeps chunks back until it has a complete, valid top-level key-value pair. For each top-level key it waits for the entire value, checks the pair against the tool's schema, and only then sends every chunk it buffered for that pair. The pause is the buffering, and the burst is the release. A tool with the top-level keys `abstract` and `meta` goes through this cycle first for `abstract` and then for `meta`.

**Option 1: leave it alone.** The default behavior with validation is adequate for most applications.

**Option 2: enable fine-grained tool calling.** If the extra responsiveness is needed, set `eager_input_streaming` to `True` on the tool definition. In Python, with `save_article_schema` as the existing definition:

```python
tools=[{**save_article_schema, "eager_input_streaming": True}]
```

The API then stops validating that tool's JSON and forwards chunks as fast as Claude can generate them, which gives a more traditional streaming behavior without delays between top-level keys. A group of chunks can end in the middle of a value rather than at a key boundary.

**Warning.** Option 2 removes API-side validation, so the application's code must be able to handle invalid JSON before the flag is turned on.